**Why this was flagged** is a collapsed section attached to a finding from Code Review, the managed service in which Claude reviews GitHub pull requests. Expanding it shows two things: why Claude flagged the issue and how it verified the problem. The section is present when the review recorded its reasoning.